After getting used to the Claude Messages API, a developer may want to survey what else Claude Platform provides before designing a larger integration. Browsing the Features overview serves that purpose, because it covers all Claude capabilities. Tools show up there, structured outputs show up there, and other capabilities follow. One more entry named in that overview, alongside tools and structured outputs, is context management.